**The Claude Code sign-in screen in VS Code says login is managed by my organization and has to be done in the terminal. Am I stuck?**

No. When you're signing in to your organization's Claude apps gateway and the message ends with `managed by your organization and must be completed in the terminal.`, update the VS Code extension first. Gateway sign-in from the chat panel requires Claude Code v2.1.316 or later, with the gateway URL set on your computer.

If the message is still there after the update, or you'd rather not update, sign in through the terminal. Install the Claude Code CLI, click **Run `claude` in terminal**, and then run this command there:

```
/login
```

The extension and the CLI share one saved login.